**Change runbook: RS256 cutover for an app that uses Sign in with Claude (beta)**

*Scenario.* An app verifies its Sign in with Claude ID token signatures in its own code today. It is adopting an identity service that can't verify ES256, so the app's tokens need to be signed with RS256.

*Before the change*

- Line up someone who holds the Admin role in the Claude Console organization, because the setting requires that role.
- Widen the hand-written verifier's `alg` check. `alg` is the token header field that names the signing algorithm. Normally the verifier accepts only the value shown as **ID token signing algorithm** on the app's **Settings** tab and rejects every other. An algorithm switch is the exception, and both ES256 and RS256 are accepted during it.

*The change*

1. Go to the OAuth apps page, https://platform.claude.com/customers/oauth-apps, and open the app.
2. On the **Settings** tab, set **ID token signing algorithm** to **RS256**.
3. Click **Save changes**.

*The next 2 minutes*

The switch takes effect within 2 minutes, and tokens may arrive under either algorithm until it does. Any component that accepts just one algorithm might reject a sign-in in this period.

*After the change*

- Narrow the verifier's check to RS256, which is now the value on the **Settings** tab.
- Expect RS256 on ID tokens from refreshes as well as from sign-ins.
- The switch leaves `sub` unchanged, and refresh tokens are not revoked by it.

*Rollback*

Set **ID token signing algorithm** back to **ES256**.